Filevine is a plugin listed in the Claude marketplace at claude.com/marketplace/plugins/filevine-api. Its listing describes the purpose in one line: "Connect Claude to Filevine through the Filevine API to securely access and work with Filevine data and functionality." The link between the two systems is the Filevine API, and the page carries an "Add to Claude" button.